An OpenTelemetry collector, single sign-on identity providers, and a secret manager or key management service are optional destinations of a self-hosted Claude Managed Agents server. Each is contacted only if you configure it. With a secret manager or key management service in place, the server also connects to the services that issue its credential for that system. Any other service that you configure the server to call is a destination as well.